Three scopes allow a key to read a Plugin by ID in a Claude Enterprise organization. `read:plugins` and `read:org_audit` each work on an Admin API key, and either one is enough. `read:compliance_org_data` works on a Compliance Access Key, but it is not accepted when the Compliance API is not enabled. These are the credential rules of Get Plugin, the Claude API endpoint at `GET /v1/organizations/plugins/{plugin_id}` in the Plugins API.